An instructor building a language-practice app has two MCP tools in mind. One draws a chart of a learner's weekly progress, and the other speaks a sentence aloud. She needs to know how a tool hands back a picture or a sound.

The `build-mcp-server` skill's tool-design reference, in the `mcp-server-dev` plugin of anthropics/claude-plugins-official, gives a content type for each. A picture goes in `image` content, which the reference lists for screenshots, charts and diagrams. Sound goes in `audio` content, listed for TTS (text-to-speech) output and recordings. The two shapes match apart from the type:

```
{ type: "image", data: base64, mimeType }
{ type: "audio", data: base64, mimeType }
```

In both, `data` carries the content encoded as base64 and `mimeType` names its format. Her progress chart would be returned as `image` content and her spoken sentence as `audio` content.